**A service tree 4 levels deep**

Four levels make up the tree of services in the Zoom Windows Meeting SDK, and those services are arranged as a hierarchy of singletons. Developers who need to navigate that tree are pointed to the file `concepts/singleton-hierarchy.md`, titled Singleton Hierarchy. It is provided by zoom-meeting-sdk-windows, a skill within the partner-built Zoom plugin in Anthropic's knowledge-work-plugins GitHub repository.